**Do chats about my Function labs get used for training?**

No. Chats in Claude that use the Function integration are not used to train Anthropic's models. The Function integration, shown as "Function Health" under Settings > Connectors, lets Function members view lab test results, ask health questions, and get nutrition plans in Claude. If you ask Claude something like "Show me my nutrition plan." through that integration, the chat stays out of model training. For the wider picture of how Anthropic collects, uses, and protects this information, read Anthropic's Consumer Health Data Privacy Policy. The connector is available to Claude Pro, Max, and Ultra users in the United States.